**Branchline: Git history beside the chat**

Branchline is a plugin in the Claude marketplace, listed at claude.com/marketplace/plugins/branchline. It shows a repository's Git history live, next to the conversation, so the state of the code and the discussion about it appear side by side.

A few Git terms describe what the view holds. A branch is a named line of commits. A tag is a name fixed to one particular commit. HEAD marks the commit that is currently checked out. The branch called main is commonly the line into which other work is merged, and a merged branch is one whose commits have already been brought into another branch.

Branchline draws a branch graph that marks both tags and HEAD. It also shows how each branch stands against main, and it points out which merged branches can be removed. The marketplace listing puts the whole display in one phrase: "a branch graph with tags and HEAD, how each branch stands against main, and which merged branches can go."

The listing makes two further claims about the plugin's behavior. First, the view updates by itself. Second, Branchline "never changes the repository without asking." The second claim bears on the merged branches that the plugin flags: according to the listing, a branch marked as removable is not deleted unless Branchline has asked first.